The morning after a large online briefing, a sales analyst wants to see who attended, who was absent, how people voted and what they asked. The Zoom Meetings API serves this through GET endpoints under `/past_webinars/{webinarId}`, a prefix separate from `/webinars/{webinarId}`. The Zoom plugin's reference in Anthropic's knowledge-work-plugins repository lists five, each with its operation ID:

```
GET /past_webinars/{webinarId}/absentees      webinarAbsentees
GET /past_webinars/{webinarId}/instances      pastWebinars
GET /past_webinars/{webinarId}/participants   listWebinarParticipants
GET /past_webinars/{webinarId}/polls          listPastWebinarPollResults
GET /past_webinars/{webinarId}/qa             listPastWebinarQA
```

For attendance the analyst calls `/participants`, and for the absent people `/absentees`. Votes come from `/polls`, which lists poll results, and audience questions from `/qa`, which lists Q&As. The remaining endpoint, `/instances`, lists past instances of the webinar. Each path is appended to `https://api.zoom.us/v2`.